The 3-statement-model skill in Anthropic's anthropics/financial-services repository has Claude review all tabs of a financial model template before populating it. Its Template Review Checklist has four items: identify which tabs exist, note any template-specific tabs beyond the common names the skill lists, understand tab dependencies such as which schedules feed the main statements, and locate input cells versus formula cells on each tab.